# Briefing: verification links, eligibility lists and Google data controls in the User Profiles API

The Claude API's beta User Profiles API registers a platform's end customers as user profiles. Besides creating, listing, reading, updating and deleting profiles, it has endpoints for three other jobs.

**Sending a customer to verification.** Create Action URL produces a link that takes the profile's end customer to the Verification Portal.

```
POST /v1/user_profiles/{user_profile_id}/action_urls
```

**Reading eligibility lists.** An eligibility list exists in versions. List Eligibility Lists returns the versions of whichever list `policy` names, ordered from newest to oldest, and Get Eligibility List reads one version. Access to both is limited to platforms that Anthropic has approved for this. Neither path contains a profile ID.

```
GET /v1/user_profiles/eligibility_lists
GET /v1/user_profiles/eligibility_lists/{eligibility_list_id}
```

**Managing data controls on Google Cloud.** Two endpoints share a path and differ by method.

```
GET  /v1/user_profiles/{user_profile_id}/providers/google/data_controls
POST /v1/user_profiles/{user_profile_id}/providers/google/data_controls
```

The `GET` form, Get Google-Managed Data Controls, returns the profile's encryption keys and storage buckets for Claude on Google Cloud's Agent Platform, along with the status of each region. The `POST` form, Update Google-Managed Data Controls, switches a control on or off, or changes which key or bucket is set for a region. The update is partial: any control or region missing from the request keeps its current setting.